A developer who wants a decision stress-tested, or who wants to work test-first, has a dedicated skill for each in the Claude marketplace plugin Matt Pocock's Skills. To stress-test a decision, the skill to invoke is:

```
/grill-me
```

For test-driven development, abbreviated TDD, the skill is named after the practice itself:

```
/tdd
```